The Canopy build plan (`prompts/canopy/BUILD_PLAN.md` in Anthropic's archived `riv2025-long-horizon-coding-agent-demo` repository) derives its project, issue and sprint Zod schemas from one base each. The Create schema holds the input fields. The Update schema calls `.partial()` on it, and for issues and sprints adds fields with `.extend()`. The full entity schema extends the Create schema with `id` and other fields, then merges `TimestampFields`, which supplies `createdAt` and `updatedAt`.

```typescript
export const TimestampFields = z.object({
  createdAt: z.string().datetime(),
  updatedAt: z.string().datetime(),
});

export const UpdateProjectSchema = CreateProjectSchema.partial();

export const ProjectSchema = CreateProjectSchema.extend({
  id: z.string().uuid(),
  issueCounter: z.number().int().default(0),
  isArchived: z.boolean().default(false),
  settings: z.record(z.unknown()).default({}),
}).merge(TimestampFields);
```